The `max_tokens` value sent with `"compaction": {"type": "summarize"}` is a ceiling on the full summarization call, thinking included. For on-demand compaction (Claude API beta, header `compact-2026-09-04`) it therefore needs enough headroom for a long summary, and a call that hits the limit yields no summary. Anthropic's Python SDK example for `claude-opus-5-6` uses 16000:

```python
response = client.beta.messages.create(
    model="claude-opus-5-6",
    max_tokens=16000,
    betas=["compact-2026-09-04"],
    messages=history,
    compaction={"type": "summarize"},
)
```

Here `client` is `anthropic.Anthropic()` and `history` is the list of messages so far.